**Where pip packages come from when Claude Science runs on Windows**

A failed package install in Claude Science on Windows may trace back to a package mirror that asks for a login. On Claude desktop app 19.39161 or later, an organization's mirror, if one exists, is the source of packages, and a login requirement makes installs fail. Versions before that use public PyPI. This applies when code runs directly on Windows, where Claude handles pip-based Python, software under Program Files, and R scripts through your own R installation. That mode is controlled by **Run directly on this PC**.